About 2.5M Unicode characters, or around 555k words, is what 1M tokens amounts to on the current Claude tokenizer. A developer with a text of 1.2M characters can use that rough ratio to see that it would fill about half of a 1M-token context window. One model with a window of that size is Claude Opus 5 (`claude-opus-5`), a legacy Opus model. Screenshots or photos can accompany the text, since Claude Opus 5 takes images as input, but its replies are text only.